Moving to a new computer takes extra preparation if you do software work in Code within Claude Desktop on Claude for Government. Your working folders need to be on the new machine in the same location they had on the old one, and you copy them there yourself. Finish this before you import the zip file exported from the old computer. Each copied folder also has to be opened in Code, where you select **Trust workspace**.